Vulnerabilities of the computer use tool, through which Claude views screenshots and controls a desktop's mouse and keyboard, include jailbreaks and prompt injection. The exposure is not unique to supported models such as Claude Opus 5.5 or Claude Sonnet 5, since any frontier AI system can be affected. Injected instructions can arrive embedded in webpages or in images. Developers should apply the precautions given in the computer use security considerations.